For a travel startup's demo, Lucas needs a short TypeScript script in which Claude answers a temperature question by calling a function he wrote. His `get_temperature` custom tool is already wrapped in `weatherServer`, an in-process MCP server made with `createSdkMcpServer`. What remains is sending the prompt and logging the answer.

The TypeScript Claude Agent SDK does this with `query`, imported from `@anthropic-ai/claude-agent-sdk`:

```typescript
import { query } from "@anthropic-ai/claude-agent-sdk";

for await (const message of query({
  prompt: "What's the temperature in San Francisco?",
  options: {
    mcpServers: { weather: weatherServer },
    allowedTools: ["mcp__weather__get_temperature"]
  }
})) {
  if (message.type === "result" && message.subtype === "success") {
    console.log(message.result);
  }
}
```

Under `options`, `mcpServers` passes in the server with the key `weather`, and `allowedTools` pre-approves the tool using that key in its fully qualified name. The condition picks out a message whose `type` is `"result"` and whose `subtype` is `"success"`, so only its `result` gets logged.